# SEP-2106 and the shape of tool schemas in MCP

The Model Context Protocol (MCP) describes each tool's data with three related fields. The `inputSchema` field describes the arguments that a tool takes, the `outputSchema` field describes what it returns, and `structuredContent` carries the returned data in a tool result. SEP-2106, a Standards Track proposal titled "Tools `inputSchema` & `outputSchema` Conform to JSON Schema 2020-12", relaxes the rules on all three. It was created on 2026-01-06 and has reached Final status.

Its aim is to give MCP servers the expressiveness of JSON Schema 2020-12 without breaking backward compatibility with existing implementations. The three fields are loosened to different degrees.

For `inputSchema`, one requirement stays: the schema must still declare `type: "object"`. Arguments to a tool are always objects, so the rule reflects what a tool call actually contains. Beside that declaration, the schema may carry any additional JSON Schema properties.

For `outputSchema`, the object requirement is gone. A tool's output can be any valid JSON, so the field takes any valid JSON Schema 2020-12 object, whether it validates an array, a primitive or a complex composition.

For `structuredContent`, the permitted values widen to match. It may hold any JSON value that the tool's `outputSchema` validates, where before it had to be an object.

Final status affects how the proposal should be read. SEP-2106 is kept as a historical record of the design as it was accepted, and changes made to the protocol afterward do not appear in it. An implementer who needs the authoritative requirements consults the current MCP specification and its changelog.